Keeping agent and environment definitions in version-controlled files is what Anthropic recommends for Claude Managed Agents. Under that arrangement a Go application is left with one responsibility, the data plane, which means opening sessions with an agent ID it has stored. Creating and updating the agents and environments, the control plane, goes to the CLI. The command that syncs the definition files is `ant apply`.